Looking at the line she is about to run, a game designer notices that there is a spot for her Asana app's ID but nowhere to type its secret. She wonders whether something was left out. Nothing is missing from the command that the Asana plugin for Claude Code provides for Asana's V2 MCP server:

```bash
claude mcp add --transport http \
  --client-id YOUR_CLIENT_ID --client-secret \
  --callback-port 8080 \
  asana https://mcp.asana.com/v2/mcp
```

Passing `--client-secret` with no value triggers a hidden prompt. She runs the command in her own terminal and, when the prompt appears, pastes the Client Secret that she copied from her OAuth app in the Asana developer console. The secret is then stored in her operating system's keychain. Because the prompt needs a real terminal, the plugin's `/asana-setup` command leaves this step to her.